On an Azure VM or VM Scale Set with more than one user-assigned managed identity, a token request for Claude API Workload Identity Federation selects the identity with a `client_id` param. The Python request below also sets the `Metadata: true` header, API version `2018-02-01`, and the resource, where `<APP_ID>` is the audience app registration's client ID:

```python
import requests

response = requests.get(
    "http://169.254.169.254/metadata/identity/oauth2/token",
    headers={"Metadata": "true"},
    params={
        "api-version": "2018-02-01",
        "resource": "api://<APP_ID>",
        "client_id": "<IDENTITY_CLIENT_ID>",
    },
    timeout=5,
)
```

The service answering at that address is the Azure Instance Metadata Service (IMDS).